Before committing an afternoon's edits, a junior web developer would like a second look at everything he touched. The sample `review-changes` skill describes such a pass. It belongs to the `code-quality` template in the create-cowork-plugin skill, which is in the cowork-plugin-management plugin of Anthropic's knowledge-work-plugins repository. Its description names triggers such as "review my changes", "check this diff" and "review for style violations".

The skill first tells Claude to get the list of changed files:

```
git diff --name-only
```

For each changed file, Claude is to read it, check it for style violations against the `coding-standards` skill from the same plugin, identify potential bugs or anti-patterns, and flag any security concerns. It then presents a summary giving the file path, the issue severity (Error, Warning or Info), and a description with a suggested fix. The severity labels let the developer tell errors apart from informational remarks.